**Q: I review protocols for a living. What does the clinical-trial-protocol skill insist on for the cover page?**

The quality checks for Step 2 (Protocol Foundation) of the clinical-trial-protocol skill in anthropics/healthcare name seven required elements for the title page: a metadata table, the protocol ID, a confidentiality statement, sponsor information, the title, regulatory IDs and a footer. Claude is told to verify these before finalizing `waypoints/02_protocol_foundation.md`. A separate check confirms that all six foundation sections, numbered 1 through 6, are included and come after the title page.